**The proxy wants credentials before Claude Code can read an artifact**

Some proxies open a tunnel only for clients that supply credentials. If Claude Code reaches such a proxy without them while Claude is reading an artifact, the proxy turns down the tunnel and the artifact host is never contacted. The remedy is basic authentication: add the credentials to the proxy URL held in `HTTPS_PROXY` or the related variable in use. The status that identifies this case is 407, shown as `artifact content fetch failed (proxy refused the connection: HTTP 407)`.